`user_location` is an optional parameter of the Claude API web search tool that localizes search results to where a user is. Its `type` must be `approximate`. Alongside that, the object needs at least one of `city`, `region`, `country` or `timezone`. This example fills in all four for San Francisco:

```json
{
  "type": "web_search_20250305",
  "name": "web_search",
  "user_location": {
    "type": "approximate",
    "city": "San Francisco",
    "region": "California",
    "country": "US",
    "timezone": "America/Los_Angeles"
  }
}
```